Three things can contribute to the `anthropic-beta` header when the Anthropic Terraform provider (public beta) lists agents. The value `managed-agents-2026-04-01` is always present, whether or not anything is configured. The provider-level `betas` come along too. Any further values go in a list of strings on the data source itself, the optional `betas` argument of `anthropic_beta_bedrock_agents`. Even this block, which leaves `betas` unset, sends `managed-agents-2026-04-01`:

```hcl
data "anthropic_beta_bedrock_agents" "all" {}
```